**Q: Tier Design in the social studies differentiation plan: table or paragraphs?**

A table. Anthropic's `k12-lesson-differentiation` skill tells Claude to write the Tier Design section of the social studies teacher plan as one `table` block and "never three labeled paragraph stacks."

The columns are Below (Group A), At (Group B) and Above (Group C). The four rows are Entry point / grounding, Scaffolds / extension, Conferring move and Worksheet tasks. A cell may be "—" where a field doesn't apply to that tier.

After the table comes one `callout` in note style for a misconception watch. It gives the misconception pattern and a teacher prompt, in at most 2 sentences for each tier that needs one.